**Matching Claude Tag error codes to their HTTP status**

A response whose `error.details.error_code` is `domain_already_exists` or `slack_channel_set_up_settings_conflict` has HTTP status 409. Status 403 goes with five other values: `remote_sessions_not_enabled`, `organization_level_scoped_api_key_required`, `compliance_configuration_restricted`, `claude_tag_writes_not_enabled`, and `api_key_scope_missing`. All seven can appear when editing a Bundle Domain, a network rule of a Claude Tag Bundle, through the Claude API's beta Update Bundle Domain endpoint, `POST /v1/organizations/claude_tag/bundles/{bundle_id}/domains/{domain_id}`.